**Do package settings build on the root file?**

A team configuring Claude Code per package might plan to keep common values at the repository root and list only the differences in each package. That layering is not how these files work. Every package has to carry a complete configuration of its own, so sibling access, sparse paths, and exclusions meant for `packages/api/` all belong in that directory's self-contained `.claude/settings.json`.